**Q: I look after a few WordPress sites and mostly care about the back-office side, like users and settings. Which part of the Wordpress MCP plugin in the Claude marketplace covers that?**

That is `wp-admin`, one of the three components of the Wordpress MCP plugin. It handles WordPress site administration through the WordPress MCP Adapter. According to its listing, `wp-admin` should be used when the user asks to "check site status", "manage users", "update settings", "check plugins", "review site health" or "manage comments". So a request to look over a site's health, or to see which plugins it has, falls under `wp-admin`. Comment management is listed there as well, rather than among the visible triggers for `wp-content`, the component that deals with posts, pages and media.